`ThinkingConfigEnabled` is the Anthropic C# SDK class that turns on thinking for Claude models released before the 4.6 generation. It carries a `BudgetTokens` value, the thinking budget, which has two limits: it must be at least 1024, and it must be less than the request's `MaxTokens`. The fragment below from a `MessageCreateParams` initializer satisfies both limits.

```csharp
MaxTokens = 16000,
Thinking = new ThinkingConfigEnabled { BudgetTokens = 4000 },
```